**On-call card: the `user_profile_not_billable` alert**

**Why this alert exists.** Our app bills customers through Linked billing (Claude Platform OAuth, beta) with `disable_operator_only_auth` turned on. Affected customers keep showing as **Linked**, so our logs are where this error has to be caught.

**What fired.** A request came from the operator service account alone, set `bill_to: "user_profile"` in `billing_policy` for a linked customer, and got `403 user_profile_not_billable`. That request shape works under operator-only authentication, the default mode, in which the service account names a user profile and bills the customer without their access token, even after the token has expired. We have disabled that mode.

**What isn't broken.** The service account can still manage user profiles and send requests that we pay for.

**Response**

1. Find the code path that sent the request and move it to the customer's own OAuth access token.
2. Check that our store has this customer's refresh token and that a request with their access token works. The Claude Console never confirmed either one, because it tests only for `billing:attribution`, `offline_access` and a default workspace.
3. If the refresh token is lost, we can't bill the customer in this mode until they link again. Contact them.

**Rollback.** In the Console, open the app's **Client authentication** tab. Under the operator service account is **Disable operator-only tokenless authentication**, which was turned on and confirmed in a dialog box. Turning it off restores the default. Rolling back also restores the default's risk: a bug that names the wrong user profile can bill the wrong customer. Before enabling the setting again, repeat the checks in step 2 for every linked customer.